A deck of 150 slides sits in the higher-risk range for Claude for M365 in PowerPoint, which covers 100 to 199 slides and calls for narrower requests. Fewer than 100 slides is the range where things work well, and 200 or more counts as use at your own risk. The numbers indicate direction only, since risk grows gradually with slide count and has no sharp cutoff.